**Controlling format and preamble without prefilling**

Developers who once fixed a reply's format or removed its preamble by writing the first words themselves, a technique called prefill, need another route on any Claude model beyond Claude 4.5 and earlier, where the Messages API answers a prefill with a 400 error. Make the final entry in `messages` a `user` turn and state the wish as an instruction: spell out the format, or request a direct answer. That instruction goes in the system prompt, the request's `system` field. The opening is no longer guaranteed as it was with a prefill, which is why your code should verify the response text.